Confirming that per-session overrides took effect needs only the create response in Claude Managed Agents (beta). Consider a Python request that switches the model to `claude-sonnet-5-6` and clears the system prompt. The returned session describes the settings it actually runs with, rather than the base agent's originals, and that description is its `agent` object, read here through `agent.model.id` and `agent.system`.

```python
session = client.beta.sessions.create(
    agent={"type": "agent_with_overrides", "id": agent.id,
           "model": {"id": "claude-sonnet-5-6"}, "system": None},
    environment_id=environment.id,
)
print(session.agent.model.id, session.agent.system)
```